`k12-check-for-understanding` is the agent skill in anthropics/k12-teacher-skills, the repository of skills included with Claude for Teachers, that builds a formative check for a math standard. The check has 1–3 items. Its distractors, meaning the incorrect answer choices, are drawn from documented misconceptions. The skill also produces a teacher guide that routes each student response to a next step.